**Who gets the confirmation email when the BAA is accepted?**

*On Claude Models on Google Cloud (Anthropic managed), where does the record go, and can a colleague be copied?*

Anthropic emails the record of acceptance of its Business Associate Agreement (BAA) to the address entered during account setup. The BAA is the agreement you accept in the Claude Console for HIPAA readiness.

You can have a copy sent to one more address, under these conditions:

- You enter it before you accept.
- It is in the same domain as the account setup address.
- The account setup address doesn't use a public email provider. If it does, you can't add a second address.

For example, if setup used `admin@example.com` on a company domain, you could add `colleague@example.com` before accepting.